**Q: reg-gap-analysis skill, claude-for-legal AI Governance plugin: what buckets does it put requirements in?**

The skill, from Anthropic's claude-for-legal repository, uses eight categories for AI regulatory requirements:

- **Transparency:** disclosures about AI use to users, employees or affected parties.
- **Impact assessment:** documentation required before deployment.
- **Human oversight:** mandatory human review, override or appeals mechanisms.
- **Accuracy / testing:** bias testing, accuracy documentation and validation.
- **Governance:** registration, record-keeping and designated responsible persons.
- **Vendor flow-down:** obligations passed down to AI vendors or passed up from them.
- **Prohibited practices:** outright bans on specific AI capabilities or uses.
- **Rights:** what affected parties can request or invoke.

Each requirement extracted in Step 2 of the workflow gets its category in the last column of the requirements table.